Two managers at an asset manager disagree about timing. The IT administrator wants to finish setting up Claude accounts first, and the risk officer wonders whether her review should wait until he is done. Anthropic's Claude adoption roadmap for financial firms, in the guide "Claude for the financial industry", says both jobs belong in the foundation phase, before the pilot, and should run in parallel.

The administrator's list is the enterprise controls that need to be configured at this stage: SSO (single sign-on), SCIM (automated user provisioning), audit logs and custom data retention. The risk officer's list is governance scoping: model risk management, SEC/FINRA alignment and data-privacy (GDPR/CCPA) review. Anthropic's guidance is that this governance work should run alongside access setup, so she starts now rather than waiting for the accounts to be ready.